**My extraction agent always makes Claude call a tool. I reused its request to preload the tool definitions into the cache and got an error. Are tools not allowed there?**

Tool definitions are fine. Loading them ahead of user traffic is one of the purposes of cache pre-warming, where a `max_tokens: 0` request writes the Claude prompt cache and generates nothing. The problem is the forced call. The Claude API rejects a `max_tokens: 0` request with an `invalid_request_error` when `tool_choice` is `{"type": "any"}` or `{"type": "tool", ...}`. A forced tool call implies output, and a zero-token budget cannot produce it. The pre-warm request can carry your `tools` array and its `cache_control` breakpoint, but it cannot carry either of those `tool_choice` values.